Making software open to everyone was a goal set at age 16 by one of the leaders profiled on Anthropic's Problem Solvers page. It led to a decade of research on training state-of-the-art models at Stanford and Google, and afterward to Replit. The person who followed that path is Michele Catasta, Replit's President & Head of AI.